**`LEGACY_TOOL_NAME_ALIASES` (Claude Agent SDK, TypeScript)**

`LEGACY_TOOL_NAME_ALIASES` is an alpha constant that requires Agent SDK v0.3.301 or later. It holds earlier tool names that permission rules, hook matchers, and the `tools` and `disallowedTools` options still accept. Each key is an earlier name and its value is the current one. For example, `Task` maps to `Agent`, and `KillShell` and `KillBash` map to `TaskStop`.

```typescript
const LEGACY_TOOL_NAME_ALIASES: Readonly<Record<string, string>>;
```